**The `prompt.change` and `agent.spawn` mod hooks**

`prompt.change` is a hook for Claude Code mods (extensions that respond to events through hooks), added in version 2.1.300 on October 14, 2026. It is raised when the prompt box's text changes without a typed edit, which covers a recalled history entry, a clear, an undo, or a plugin's fill. `agent.spawn`, an existing mod hook, gained a new ability in that version: rewriting a workflow agent's `prompt` and `model`. Before 2.1.300, refusing was the only thing it could do with workflow agents.